**Q: Which Android SDK build was the Zoom plugin's Meeting SDK Android Guide checked against?**

The Meeting SDK Android Guide records `zoom-sdk-android-6.7.5.37500` as the local package that was checked. The guide belongs to the partner-built Zoom plugin for Claude in the GitHub repository anthropics/knowledge-work-plugins, and the package name appears in its validation snapshot, the part that lists the materials used for checking. According to that snapshot, the package contains three things: the file `mobilertc.aar`, sample apps, and dynamic sample modules. This local check sits alongside two other items in the snapshot, which are the crawled documentation paths and an API reference snapshot of classes, interfaces and functions.